A chief executive of a dental-supply company has a few minutes between meetings and a long analysis of rivals in his inbox. He wants to know whether the top of the document will give him the main point.

If the document came from the `competitive-brief` skill in the Marketing plugin of Anthropic's `knowledge-work-plugins` repository, it opens with an executive summary. That first part has two elements. One is a 2-3 sentence overview of the competitive landscape. The other is a key takeaway that names the user's biggest opportunity and biggest threat. Reading just those lines tells him how the field looks, what is most worth pursuing, and what poses the most danger. The detail comes afterward, beginning with the competitor profiles in the second part of the brief.